**Decision guide: does the Layerz: Financial Models plugin match the job?**

These four checks compare a planning task with what the Claude marketplace listing says about Layerz: Financial Models (claude.com/marketplace/plugins/layerz).

*Check 1: the format of the deliverable.* If the result has to end up in a spreadsheet, the relevant claim is the export. According to the listing, Layerz models are exported to standard Excel with live formulas. The listing also describes the models as versioned.

*Check 2: the type of plan.* The plugin covers cash flow plans, business plans, forecasts and budgets. A task that falls into one of those four types is within its stated scope.

*Check 3: who builds and maintains the plan.* In Layerz, the user's agent does the building, and it also keeps each plan as a live financial model. Such a model is made up of items, formulas, dependencies and scenarios.

*Check 4: whether a skill fits the activity.* The plugin comes with five skills, named first session, business plan, monthly close, scenarios and cash, and review and fix. All five run on top of the hosted Layerz MCP (Model Context Protocol) server.

As an example, consider a founder who wants an agent to draft a business plan and then hand an Excel file to a colleague. Business plans are one of the four supported types, business plan is one of the five skills, and the listing states that the model exports to standard Excel with its formulas live.